**Q: Our pay period ended March 31 but people got paid April 4. I assumed the whole entry belongs in March since that's when the period closed. Am I wrong?**

Partly. Under the payroll-prep skill in Anthropic's small-business plugin, the period a payroll entry lands in should match the pay date, not the period end. The skill's Books Sync reference calls this situation the month-end straddle and uses your exact dates as its example: a period ending March 31 with an April 4 pay date posts to April cash. The wages go to March only if the owner accrues, that is, records wages in the month they were worked. Since the treatment depends on how you keep your books, the skill tells Claude to ask which one you use rather than picking one.